**The "Update in Claude" message**

"Update in Claude" is a message that a custom Claude for Android widget can show when the Claude app hasn't been opened online at least once a week. The widget can then stop getting new content from connected apps, Claude, or a scheduled task. The scheduled task itself keeps running until it is deleted. Custom home screen widgets are in beta on the Pro, Max, and Ultra plans.